# Runbook: Detecting Organizations That Join or Leave the Tree

Schedule this Python job to notice changes in the set of organizations under a Claude Enterprise parent, using the Claude Compliance API. One Compliance Access Key is enough when it covers the parent organization, because it returns data from every linked organization below.

```python
import os
import requests

URL = "https://api.anthropic.com/v1/compliance/organizations"
HEADERS = {
    "x-api-key": os.environ["ANTHROPIC_COMPLIANCE_ACCESS_KEY"],
    "anthropic-version": "2026-10-21",
}
KNOWN = {"claude_enterprise", "claude_team", "claude_platform"}

def snapshot():
    orgs, params = {}, {}
    while True:
        resp = requests.get(URL, headers=HEADERS, params=params)
        resp.raise_for_status()
        body = resp.json()
        for org in body["data"]:
            kind = org["organization_type"]
            orgs[org["uuid"]] = kind if kind in KNOWN else None
        if not body["has_more"]:
            return orgs
        params = {"page": body["next_page"]}
```

1. Call `snapshot()` on each run. It walks every page by returning the `next_page` token untouched as `page`. The Activity Feed's `before_id`/`after_id` cursors are a separate scheme.
2. Compare the UUIDs with those from the previous run.
3. Keep the `KNOWN` check. The three values mean a claude.ai Enterprise organization, a claude.ai Team organization, and a Claude Console organization. Other kinds report `null`, and since Anthropic can add values, an unrecognized one is treated the same way.
4. Look for matching events in the Activity Feed. The membership activity types are `org_parent_join_proposal_created`, `org_join_proposal_decided`, `org_deletion_requested`, and `org_deleted_via_bulk`.
5. Narrow the feed with `organization_ids[]` when needed. The filter accepts the stored `uuid` or the `org_`-prefixed form. Chat retrieval and the remote session list have the same filter, while the local session list has none.